Upgrading the server behind a comedy writers' joke-tracking tool means interrupting sessions in progress. The developer can ask the worker process to exit or terminate it outright, and wants to know what each does to the agent's notes.

For self-hosted Claude Managed Agents (beta), a graceful stop mid-session still uploads new and changed files to the memory store and removes the store directories. Stopping the session's work item does the same. Neither sends deletions, so a joke the agent discarded stays in the store unless an earlier sync removed it.

Killing the worker skips teardown entirely. Unsynced edits are lost, and the directories under `/mnt/memory/` stay on disk. Leftovers matter, because a worker fails a work item when anything already exists at a store's path. The graceful stop is the one to use.